**Q: Is "Ask Claude" something Anthropic built for its own staff? I got the impression it's an internal tool.**

Your impression is correct. Ask Claude is an internal knowledge assistant that Anthropic developed, described in the company's Enterprise AI Transformation Guide. It connects to all company documentation sources through integrations built on MCP, the Model Context Protocol. New hires at Anthropic use Ask Claude during onboarding for questions they might hesitate to put to colleagues. The guide gives two examples: "What does this acronym stand for?" and "How do I get an employee verification letter?"